**Q: Once bids come back, what does the supplier-quote-request skill do with them, especially when a supplier skipped something I asked for?**

A: In the Claude for Manufacturing plugin, each returned bid is read into a shared contract, `shared/contracts/supplier-bid.md`. That contract mirrors the mandated bid structure field for field, the structure that covers unit price by quantity, tooling and NRE (non-recurring engineering), tooling ownership, lead time, minimum order quantity, currency, price validity and exclusions. Any field the supplier did not supply is listed in `fields_missing`. The restatement request, which asks the supplier to resend the bid in the required shape, names each missing field. From there, the skill's bid-comparability reference points on to `bid-comparison.md`.